# Reading the thinking count in a Claude Messages API response

Adaptive thinking is the mode in which Claude judges, one request at a time, whether to reason before answering and how long to spend on it. Because the developer sets no amount in advance, the amount actually spent is read afterward, from the `usage` object of the response:

```json
{
  "usage": {
    "output_tokens": 505,
    "output_tokens_details": {
      "thinking_tokens": 163
    }
  }
}
```

Here `output_tokens` is 505. One level down, inside `output_tokens_details`, the `thinking_tokens` field shows that 163 tokens went to thinking. Three properties of adaptive thinking help explain a count that looks surprising.

**Forced tool calls carry no thinking.** If the request used `tool_choice` to force a call, the response opens with that call and contains no thinking, adaptive mode notwithstanding. Forced tool use is also rejected outright by some models.

**Conversation length pulls the count down.** Per-request thinking tends to fall as the exchange grows, so a smaller number deep into a conversation can reflect that tendency. When a difficult turn arrives late, prompt guidance is the remedy, such as closing the user message with `Please think hard before responding.`

**High effort pushes toward the ceiling.** Effort is the setting that changes how often and how deeply Claude thinks, with levels `low`, `medium`, `high`, `xhigh` and `max`. From `high` upward, Claude is more likely to consume all of `max_tokens`, the request's output limit. At those three upper levels, set the limit with room to spare.